**Q: Once Claude Code is hooked up to Unreal Editor through Unreal Engine Skills, I can just describe what I want in plain English, correct?**

Correct. With the plugin connected to the editor's Model Context Protocol (MCP) server, you ask Claude for work naturally. The Unreal Engine Skills marketplace listing offers five example prompts:

- "Spawn a BP_Enemy at the player start location"
- "Create a new material instance from M_Base with roughness set to 0.3"
- "Add a Niagara emitter to the campfire actor"
- "Set up a montage in Sequencer for the intro cutscene"
- "Run the automation tests for the inventory system"

Getting connected requires the ModelContextProtocol and AllToolsets plugins to be enabled in Unreal Editor and `ModelContextProtocol.StartServer` to be run in the console.